"The service already has an API, so why add another server?" asks Viktor, a backend developer reviewing a colleague's plan for a Claude-powered project tracker. He has called plenty of APIs and sees no gain in putting something between his code and the service.

The difference lies in what Viktor has to write. When he calls a service's API directly for Claude's benefit, he still has to write the tool schemas, which define each tool, and the function implementations, which make the calls. A Model Context Protocol (MCP) Server, which is a wrapper around an outside service, provides those tool schemas and functions already defined. Viktor's server connects to it as an MCP Client, and Claude can use the pre-built tools. What he gains is the development time that would otherwise go into authoring each schema and function.